`create-settings-command.md`, the example settings command in Anthropic's plugin-dev toolkit for Claude Code, asks the user two questions, and each accepts a single choice. The first is "Enable plugin for this project?", answered Yes or No. The second is "Validation mode?", which has three options. Strict is described as "Maximum validation and security checks", Standard as "Balanced validation (recommended)", and Lenient as "Minimal validation only". Standard is the option that the example marks as recommended.